The Claude Tag Update Slack Workspace endpoint, `POST /v1/organizations/claude_tag/slack_workspaces/{id}` in the Claude API (beta), lists four error codes under HTTP status 403. They are `api_key_scope_missing`, `claude_tag_writes_not_enabled`, `compliance_configuration_restricted` and `organization_level_scoped_api_key_required`. Whichever one applies is given as the value of `error.details.error_code` in the response body, and the general HTTP errors remain possible as well.